A technical writer built a Claude Code skill for release notes and named a particular model at the top of its file. At her new employer the skill still works, but it runs on whatever model her session is using.

The employer's `availableModels` allowlist, set in managed or policy settings, applies to the `model` frontmatter in skills and commands. When that override stays blocked, Claude Code ignores it, and the skill or command runs on the session model. A skill or command that runs in a subagent follows the subagent rule instead: it runs on a fallback model rather than failing.

Administrators have one gap to close. To stop a skill or command from running on a Default model that the list excludes, they must set `enforceAvailableModels` in addition to `availableModels`.